The grant-rfp-writer skill belongs to Anthropic's small-business plugin, which lives in the anthropics/knowledge-work-plugins repository on GitHub. Among the skill's reference files is `small-business/skills/grant-rfp-writer/reference/gotchas.md`, a list of ways that grant applications and responses to an RFP (request for proposals) go wrong. The file describes its entries as "Failure modes that waste an evening, lose a winnable bid, or put the organization at legal risk." Each entry explains why the mistake matters and then sets a bad example beside a good one.